**Q: New to this. The Claude Cookbook notebook on synthetic test data keeps talking about "variables" in a prompt. Does it mean Python variables?**

No. In "Generate synthetic test data for your prompt template" (Claude Cookbook, August 16, 2024), a variable is a placeholder inside a prompt template, written in double curly braces. The notebook's opening example looks like this:

```
Here's some things I want you to analyze:

{{thing1}}

{{thing2}}

These things are [description of things]. Please read them carefully and [do some task].
```

Here `thing1` and `thing2` are the variables. Each is replaced with actual content when the prompt is used. The aim is a prompt that behaves well across many different possible values of those variables, which is why the notebook generates values to test with.